**Q: The CLAUDE.md files in claude-code-playground are exact copies of the originals, correct?**

Not necessarily. The files in the `claude-code/claude-md/` directory of the GitHub repository anthropics/claude-code-playground are real `CLAUDE.md` files that people on the team use, but they are cleaned up first. Before a file is added to the directory, anything project-internal is scrubbed out of it. The directory's README states the consequence directly: "some may be lightly edited from the original." The word is "some", so a given file may or may not differ from the version used in its project, and where edits exist they are described as light. You shouldn't assume any particular file there matches its original word for word.